**Troubleshooting the Claude Code chat panel in VS Code**

*I have no file open and want to start a chat.* The Claude icon at the top right of the editor opens the chat panel while a file is open. With no file open, click **Claude Code** in the Status Bar, which opens the panel in either situation.

*My chat panel doesn't look like the default design.* The design to compare against is the default for first-time installs in desktop VS Code as of v2.1.339. If your panel differs from it, turn on the **New Look** setting.

*I clicked Stop, but something is still running.* The **Stop** button, which takes the place of the send arrow while Claude works and the prompt box is empty, stops Claude's response. Work that Claude started in the background can continue after the click.

*My terminal's title has a space in it, and I want to reference its output.* Type `@terminal:` in the prompt box, then the title with each space replaced by an underscore. For a terminal titled "dev server", write:

```
@terminal:dev_server
```

*Claude knows which file I have open, though I never mentioned it.* The extension sends the open file's path automatically by default. Turn off the Attach Open File setting, `claudeCode.attachOpenFile`, to stop that.

*I turned off Attach Open File, and the file still went along with a message.* Check whether the message included text you had selected in that file. With the setting off, the file stays out unless your message contains a selection from it.